**We want one support bot with fixed settings, but occasionally a single run needs a different model or tool set. How does Claude Managed Agents handle that?**

Put the standard configuration on the Agent and override per session. In Claude Managed Agents, the Agent is a persisted, versioned object at `/v1/agents` that defines capabilities and persona: the model, system prompt, tools, MCP servers and skills. Your support bot's normal setup belongs there, and sessions reference it by ID.

For the occasional special run, a session can override `model`, `system` or `tools`. The override is limited to that session only, so other sessions that reference the same agent are not affected, and you don't need to edit the agent for a one-off change.